**Q: Am I right that the `daily-production-report` skill in Claude for Manufacturing is supposed to hold back a suggested schedule move if part of the analysis is missing?**

Yes. The skill calls such a suggestion a reschedule proposal, and its `reschedule-scope.md` file requires four parts:

1. The move, including the changeover it implies.
2. What the move displaces.
3. What still misses after the move.
4. What was checked, and what was not.

According to the file, "A proposal missing any of them is not actionable and should not be offered." One distinction matters here. When the changeover cost genuinely can't be estimated, saying so explicitly counts as degradation and not as omission, so the proposal can still be offered with that gap stated.